A craft brewery's tasting-notes writer shares one Claude Sonnet 5.6 setup on Azure with the company's label-copy tool, and the developer wants the two to have separate rate limits. Claude in Microsoft Foundry handles this with deployments, the model instances that an application calls. The same model can be deployed several times under different names, for separate configurations, versions, or rate limits.

The `model` parameter takes the deployment name. A default deployment is named after its model ID, so `claude-sonnet-5-6` works for that one. A deployment given a custom name in the Foundry portal must be called by that name, as in this Python SDK request:

```python
import os
from anthropic import AnthropicFoundry

client = AnthropicFoundry(
    api_key=os.environ.get("ANTHROPIC_FOUNDRY_API_KEY"),
    resource="example-resource",
)

message = client.messages.create(
    model="tasting-notes",  # custom deployment name
    max_tokens=1024,
    messages=[{"role": "user", "content": "Describe a dry stout."}],
)
```

The name cannot be changed after creation.